Claude Platform OAuth includes Linked billing among its features, so customer-paid Claude usage runs through an OAuth app that the developer registers for the product. Each customer links their Claude organization to that app a single time. Claude Platform OAuth is a Beta Service: prerelease software provided under the developer's agreement with Anthropic, such as the Commercial Terms of Service, and the Service Specific Terms. During the beta its behavior, endpoints and parameters can change, and it might not be suitable for production use.